**Showing a report that Claude writes before waiting**

Suppose a build and a test run are both async calls on the Claude Messages API, meaning the application marked each as running and sends the results later. The build finishes, Claude reports on it, and then Claude calls the `wait` tool for the tests. Because the report comes ahead of a tool call, it may not reach the application as a `text` block on some models. When the user has to see reports like this one, the fix is to give Claude a tool that sends the user a message, for example `send_to_user`. No single model owns this approach.